Tomás inherited an authentication module whose functions have almost no comments, and a new teammate starts on Monday. He needs the code explained in place without writing every comment by hand.

Claude Code can handle this in four prompts: find the gaps, fill them, improve the result, and verify it.

```text
find functions without proper JSDoc comments in the auth module
```

```text
add JSDoc comments to the undocumented functions in auth.js
```

```text
improve the generated documentation with more context and examples
```

```text
check if the documentation follows our project standards
```

It helps if Tomás names the documentation style he wants, such as JSDoc or docstrings, and asks for examples to be included. Public APIs, interfaces and complex logic are the parts for which he should request documentation.